**Sorting exercise: which kind of Anthropic Python SDK release could carry this change?**

The `anthropic` package, the Python SDK for the Claude API, mostly observes SemVer (https://semver.org/spec/v2.0.0.html) but permits some backward-incompatible changes in minor versions. For each imagined change below, decide whether a minor release could include it.

**1. An annotation is tightened. Programs behave identically when run, but some no longer pass static type checking.**
A minor release is possible. Only static types are affected and nothing breaks at runtime, which the SDK's policy allows even though the change is incompatible.

**2. A helper inside the library is restructured. It could be imported, but it was never documented or meant for outside callers.**
This too may ship in a minor version. Being technically public gives such internals no protection, and an application that depended on the helper could break without any major version change.

**3. A behavior is adjusted in a way that almost no real application is expected to notice.**
Again a minor release qualifies. Incompatible changes not expected to impact the vast majority of users in practice form the third exception.

**4. The SDK begins sending requests with a newer Claude API version.**
This one belongs to a major version. All Claude API requests use an API version, and through this SDK it is the one that was current when the installed major version came out.

Items 1 to 3 are what a minor upgrade might bring along. Item 4 is what distinguishes a major upgrade, such as the step to 2.0.0, the first release to use `2026-10-21`.